# Questions and Answers: Risk Flags in the integration-management Skill

The integration-management skill, in the corporate-legal plugin of Anthropic's claude-for-legal repository, tracks consents and contract assignments after an acquisition closes. These questions cover the warnings that it is designed to raise.

**Why are change of control contracts singled out?**
Such a clause gives the counterparty a termination or consent right triggered by the deal, and it may have triggered on the close date itself. The counterparty's right to terminate could therefore be running already. The skill instructs Claude to present these Tier 3 contracts apart from the rest and prominently, with immediate counterparty contact as the required action.

**Which contracts have a hard deadline?**
Tier 1 contracts do. Any contract named in the purchase agreement's Required Consents schedule moves to Tier 1 no matter how its assignment mechanism was classified. Consent for it must be obtained, and its `pa_deadline` value comes from that schedule.

**How does the status report show progress on those consents?**
It displays the deadline with the days remaining and tallies how many consents are obtained, in negotiation, at outreach sent, not started, or refused.

**What earns an at-risk flag, and what happens on a refusal?**
A counterparty is at risk when its deadline is approaching and it has given no response to outreach. A refusal is flagged with the words "PA obligation not met; escalate to outside counsel", where PA stands for purchase agreement.

**Can the report be shared freely?**
The report begins with a work-product header and a caution on this point. Because it draws on the purchase agreement, diligence findings and post-closing integration records, it takes on their privilege and confidentiality status. Distributing it beyond the privilege circle can waive privilege, so the recipient list should be confirmed before it is sent.